A circuit-board review agent runs on Claude Opus 5.5 at `high` effort with the 1-hour prompt cache. Engineers answer quickly on roughly nine turns out of ten and occasionally walk to the bench. The team wants a cheaper way to survive those breaks.

Keep-alive requests, sent with `max_tokens: 1` during a pause to refresh the 5-minute cache, suit this pattern. In Anthropic's September 2026 triage-job runs with 5% and 10% of turns paused, they cost 10% to 18% less than the 1-hour setting at `high`, and 8% to 13% less at the default effort, `medium`. Removing between-session noise gives about 10% to 15%.

Check the logs first, because long pauses before every turn reverse the result. Keep-alives then cost 9% to 10% more than the 1-hour setting at 20 minutes, and 56% to 58% more at 45 minutes.